**Q: Sanity check: web search on the Claude API works out to a cent per search, and that's the total, yes?**

A cent per search is the correct fee ($10 USD per 1,000 searches), but it isn't the total. Content that Claude's web search tool generates is also billed at standard token rates for the model you use.

Search results count as input tokens in two places. They count within the same turn while Claude keeps searching, and they count again in later turns of the conversation. In a chat where Claude searches on the first question and the user then asks several follow-ups, those results are input tokens on the follow-up turns too. Budget the search fee and the token cost as separate lines.